`https://auth.claude.com/v1/oauth/revoke` is the revocation endpoint of Claude Platform OAuth (beta). It follows token revocation (RFC 7009) and also accepts connection IDs and user profile IDs. A request names exactly one of `token`, `connection_id`, or `user_profile_id`; sending none or several returns `invalid_request`. A form-encoded body that targets a connection, the record of a link to your app, looks like this (line breaks added for reading):

```
client_id=YOUR_CLIENT_ID
&client_assertion_type=urn:ietf:params:oauth:client-assertion-type:jwt-bearer
&client_assertion=YOUR_JWT
&connection_id=ocon_...
```